When a plugin is submitted to Anthropic's directory from a private GitHub repository, Anthropic receives an upload of the repository's source for automated scanning, and Anthropic reviewers can see it. The submitter has to agree to that before the developer portal at claude.ai/directory/manage will read the repository. The request for confirmation arrives with the message **This repository is private.**